**`cat > config/mcp-proxy.yaml <<EOF`: generating the proxy config**

`cat > config/mcp-proxy.yaml <<EOF` writes the proxy config for a Docker Compose deployment of MCP tunnels on Claude Platform (research preview). The programmatic-access version follows, and the manual version is identical apart from omitting `shutdown_timeout: 30s`.

```bash
cat > config/mcp-proxy.yaml <<EOF
listen_addr: ":8080"
log_level: info
shutdown_timeout: 30s
tunnel_domain: ${TUNNEL_DOMAIN}
tls:
  cert_file: /data/tls.crt
  key_file: /data/tls.key
routes:
  echo: http://hello-mcp:9000
EOF
```

Both `/data/...` paths refer to the inside of the container, where `./data` is mounted read-only. The config itself is mounted read-only at `/etc/mcp-gateway/config.yaml`.